**Q: When a user's connection drops in my Zoom Video SDK web app, what should the app do? And can I tell them why they got disconnected?**

The Zoom plugin for Claude has a `connection-change` example for the Zoom Video SDK for Web that treats each kind of trouble differently. On `'Reconnecting'` it shows a reconnecting UI. On `'Fail'` it logs an error with the reason. On `'Closed'` it runs cleanup and shows a disconnect message that is given the reason, so yes, you can tell the user why. Disconnect reasons include `'ended by host'`, `'kicked by host'` and `'session ended'`, and the example notes that the list continues beyond those. The `'Closed'` case passes `reason` to this function:

```javascript
function handleDisconnect(reason) {
  cleanup();
  showDisconnectMessage(reason);
}
```